# Code review: a fast mode fallback helper

The change under review uses the Anthropic Python SDK to call Claude Opus 5.5 on the Claude API in fast mode (`speed="fast"`), reverting to standard speed when rate limited.

```python
import anthropic

client = anthropic.Anthropic()


def ask(**params):
    try:
        return client.with_options(max_retries=0).messages.create(**params)
    except anthropic.RateLimitError:
        del params["speed"]
        return ask(**params)


response = ask(
    model="claude-opus-5-5",
    max_tokens=1024,
    speed="fast",
    messages=[{"role": "user", "content": "Hello"}],
)
```

**1. Guard the deletion.** If the standard-speed retry is rate limited too, `speed` is already gone and `del` fails. Delete it only when `params.get("speed") == "fast"`, and re-raise in every other case.

**2. Restore resilience.** Using `max_retries=0` disables more than rate limit retries: overloaded and internal server errors are no longer retried either. Add a handler for `anthropic.APIStatusError` and `anthropic.APIConnectionError`. Re-raise any status error with `status_code < 500`, and resend the others. Bound the resends with a counter such as `max_attempts=3`, decrementing it on each resend and raising when it reaches 1.

**3. Record the speed.** Callers cannot currently tell which path served them. The response's `usage` object has a `speed` field, so `print(response.usage.speed)` gives `"fast"` or `"standard"`.

**4. Note the Foundry difference.** On Claude in Microsoft Foundry the deployment fixes the speed and requests omit `speed`. A version for that platform must retry against a standard model deployment, such as `claude-opus-5-5` in place of `claude-opus-5-5-fast`.

**5. Translate the setting when porting.** Python's `max_retries` becomes `maxRetries` in TypeScript and PHP, `.maxRetries()` in Java, `MaxRetries` in C#, `option.WithMaxRetries()` in Go and `.max_retries()` in Rust.